**Detecting expired requests in a Claude batch**

*Expired batch requests, C# SDK. How do I spot them?*

Call `TryPickExpired` on the result item's `Result` property. When you read Message Batches output through `client.Messages.Batches.ResultsStreaming` in the Anthropic C# SDK, each `item.Result` offers four picker methods:

- `TryPickSucceeded` for a request that produced a response
- `TryPickErrored` for a request that failed with an error
- `TryPickCanceled` for a request that was canceled
- `TryPickExpired` for a request that expired

Canceled and expired are separate outcomes from errored. Code that only checks `TryPickSucceeded` and `TryPickErrored` has no branch for them, so add checks for `TryPickCanceled` and `TryPickExpired` if you want those requests reported.